**I'm adding an npm package to an MCP Registry listing that already has a remote endpoint. Do I declare the transport the same way in both places, with a plain `type` field?**

The two shapes differ in the MCP Registry documentation's example of a `server.json` that combines both installation methods. The `remotes` entry, which describes the remote endpoint, names its transport directly in `type`:

```json
{"type": "streamable-http", "url": "https://email.example.com/mcp"}
```

The npm entry under `packages` puts it in a nested `transport` object, next to `registryType`, `identifier` and `version`:

```json
{
  "registryType": "npm",
  "identifier": "@example/email-integration-mcp",
  "version": "1.0.0",
  "transport": {"type": "stdio"}
}
```

So `"streamable-http"` is a direct property of the remote entry, while `"stdio"` lives one level deeper in the package entry. The MCP Registry is in preview, so breaking changes may occur before general availability.